Marcus trains new warehouse supervisors. He had Claude generate slides for an onboarding presentation, and most of them work well, but the wording on the shift-handover slide is too long to read from the back of the room. He assumes that an AI tool only produces fresh slides, so he prepares either to retype the text himself or to request the whole presentation again.

Neither workaround is necessary. Claude for PowerPoint, also called Claude in PowerPoint, edits slide content in addition to generating new slides. Marcus can describe the change that he needs, such as "Shorten the text on the shift-handover slide," and Claude helps with that edit inside PowerPoint. Building and editing both happen in the app, so the tool that created his slides also handles the revision.